**When a Claude API stream is cut off in PHP**

A connection lost partway through a stream has two possible outcomes in the Anthropic PHP SDK: the underlying HTTP client throws its own exception, or nothing is thrown. If the client is Guzzle 7 and the connection is reset, the exception is PHP's `\RuntimeException`. The silent outcome occurs when the server closes the connection, and the stream simply ends. To detect it, record whether your code received a `message_stop` event.

```php
try {
    // read the stream and note whether message_stop arrives
} catch (\RuntimeException $e) {
    // Guzzle 7: connection reset mid-stream
}
```